**Making screenshots and click positions agree (Anthropic Python SDK)**

For positions to match what a screenshot shows, a browser driver has two choices: take viewport-only captures at device scale factor 1, or convert the coordinates in its own code. Full-page captures do not fit the frame that the positions refer to. Nothing in the SDK resizes an image for you, and one that is over the model's image limits is rejected by the API. These rules follow from how the browser toolset defines coordinates, as viewport pixels within a full-viewport screenshot.